**Seeing which JSON schema the Anthropic Ruby SDK sends for a model class**

A Ruby developer who wants to know what schema goes to the API for a model class can call one method on that class. In version 2.21.0 (2026-12-14) of the Anthropic Ruby SDK, the schema on the request and the return value of `Model.to_json_schema` became identical. This held whether the class was supplied through `output_config[:format]` or through `output_format`, which is deprecated. Overriding the method controls the request directly, because whatever an overridden `to_json_schema` returns is what gets sent.

```ruby
schema = Model.to_json_schema  # matches the schema on the request
```